# Code review: a usage panel built on `SDKUsageReport`

A pull request adds a plan usage panel to an application that uses the TypeScript Agent SDK (v0.3.273 or later). The function reads `SDKUsageReport`, the experimental structured form of the `/usage` report.

```typescript
import type { SDKUsageReport } from "@anthropic-ai/claude-agent-sdk";

function panel(report: SDKUsageReport) {
  const rows = report.rate_limits?.limits ?? [];
  if (rows.length === 0) console.log("The server reports no meters");
  rows.sort((a, b) => b.percent - a.percent);
  for (const row of rows) {
    const weekly = row.scope?.model?.display_name.includes("week");
    console.log(weekly, `${row.percent * 100}%`, new Date(row.resets_at!));
  }
  const cap = report.rate_limits?.extra_usage?.monthly_limit ?? "Unlimited";
  console.log(cap);
}
```

**The "no meters" message.** Defaulting to `[]` merges two states. An empty `limits` array means the server reported no meters, whereas `null` means Claude Code has no rows to report. The message is true only for the first.

**The sort.** Remove it. The server owns which meters apply and their scope, labels, severity and order, so the rows should be rendered verbatim, grouped under each row's `group` (such as `session` or `weekly`) in the server's order.

**The `weekly` test.** `display_name` is only the server's label inside the optional `scope`, which says whether a scoped row is for a `model` or a `surface`. Classify on `kind`, with values such as `session`, `weekly_all` and `weekly_scoped`, and never on a label.

**The percentage.** `percent` already runs from 0 to 100 as the share of the window used, so multiplying is wrong.

**The date.** `resets_at` is an ISO 8601 timestamp or `null`. The `!` assertion hides the `null` case.

**The cap.** A `null` `monthly_limit` says that this account has no spending cap of its own. On Team and Enterprise plans, the panel must not print it as "Unlimited".